**When I share an article on LinkedIn, I want readers to see what the article says versus what I think. Is it true that the Automations.app plugin's link skill keeps those apart?**

It is true, going by the plugin's Claude marketplace listing. The `linkedin-link-commentary-post` skill in LinkedIn Posts Skills - Automations.app drafts LinkedIn commentary on a real article, resource or news item. The listing says it distinguishes the facts that come from the linked item from the author's own analysis, which is the separation you describe. It names one more task as well: verifying the destination, meaning the place the link leads. The skill's description specifies that the item under discussion is a real one.